**Advice that can be sent back but never opened**

Some guidance from the Claude API advisor tool (beta) is unreadable to the developer, whose only use for it is replay in the conversation history. This happens when the advising model is Claude Fable 5.2, 5.1 or 5, Claude Mythos 5.2, 5.1 or 5, Claude Opus 5.6, 5.5 or 5, Claude Sonnet 5.6 or 5.5, or Claude Haiku 5.5. A test that expects `.text` on such a result finds nothing, because the payload is under `encrypted_content` and the `content` type is `advisor_redacted_result`. Appending the whole response replays it, as in this Python line:

```python
messages.append({"role": "assistant", "content": response.content})
```